**Domain filters on a Claude Code web search**

A web search in Claude Code can be limited to certain sites or can leave certain sites out, and a PreToolUse hook can see either choice before the search runs. Domains to drop from the results appear in the array `blocked_domains`. Domains that results must come from appear in the array `allowed_domains`. Neither array is required. The words being searched for are in `query`. All three sit in the `tool_input` that the `WebSearch` tool sends.

```json
"tool_input": {
  "query": "react hooks best practices",
  "blocked_domains": ["spam.example.com"]
}
```